Finding out where a Claude API federation rule (a binding from an external OIDC identity to Anthropic) is enabled means reading three values in the beta Update Federation Rule response. Organization-wide enablement shows in the boolean `applies_to_all_workspaces`, a list of workspaces in the string array `workspace_ids`, and a single binding in the string `workspace_id`. For rules enabled through the boolean or the array, the target service account must be a member of the workspace, and it is implicitly a member of the default one; rules carrying only the legacy `workspace_id` do not enforce this. The call requires an `org:admin` OAuth token, not an Admin API key.